**Briefing: why equal access to Claude produces unequal results**

Seat count does not decide what an investment firm gets from Claude, according to Anthropic's guide "The AI Investment Firm". Two firms can give access to the same number of people and come away with different results. The guide traces the gap to what each firm has built around Claude, and it names three factors:

- which systems Claude can read and write;
- how much of the work Claude is trusted to finish;
- whether the team's best methods are written down where everyone can run them.

Anthropic reports a two-step relationship in the deployments it sees. Impact grows as the work Claude can do becomes more complex, and that complexity in turn grows with the access and trust a firm has extended to Claude.

The typical starting point, the guide says, is a chat assistant, which most firms give employees for drafting emails or doing research. Firms that climb the maturity ladder go further: they connect Claude to the systems their teams use and entrust it with more complex work. Employees gain fluency along the way, progressing from single tasks to several workflows run in parallel.

Governance is part of the requirement. Firms need to settle who can publish skills, what data each workflow can reach, and who owns the results. The guide treats this as an investment that continues throughout the life of the program.